**`"registryType": "nuget"`**

`"registryType": "nuget"` labels a package entry in `server.json` as a NuGet package for the MCP Registry, the preview-stage registry of Model Context Protocol (MCP) servers. The entry's `identifier` is a value such as `Username.AzureDevOpsMcp`. Support for this type currently covers only the official NuGet registry, `https://api.nuget.org/v3/index.json`.

```json
{
  "registryType": "nuget",
  "identifier": "Username.AzureDevOpsMcp",
  "version": "1.0.0",
  "transport": { "type": "stdio" }
}
```